**Q: So I staged a seat release in the ACME Tickets portal from anthropics/commerce-agents, typed "Good — apply the release," and nothing changed. Did I break something?**

Nothing is broken; that is the default behavior. In the entertainment demo's merchant portal, a staged change is applied by the button on its preview card, and a chat message asking to apply it has no effect until the change is approved on that card. Approve it there and the release goes through. If you want an approval given in chat to apply the change, use this setting:

```bash
MERCHANT_REQUIRE_HOST_APPROVAL=0
```

Without that setting, the preview card's button remains the step that applies staged changes such as hold releases, price moves and promotions.